Pulling container images and writing logs are handled by a dedicated IAM role in the AWS deployment of the Claude Code Agent. That role carries `AmazonECSTaskExecutionRolePolicy` together with `secretsmanager:GetSecretValue`, and it is called the Execution Role. It has one counterpart, the Task Role, which holds the container's own permissions, so the stack creates two roles in total. This design comes from the CDK stack in Anthropic's riv2025-long-horizon-coding-agent-demo repository, which was built for the AWS re:Invent 2025 demo and has since been archived.